Someone wiring up sharing in the Zoom Video SDK for Web has four event names to start from: `share-content-change`, `share-privilege-change`, `passively-stop-share` and `active-share-change`, together forming the Share category. The Audio category also counts four, namely `auto-play-audio-failed`, `active-speaker`, `host-ask-unmute-audio` and `current-audio-change`. Both lists are rows of the quick reference table that the Zoom plugin for Claude includes in its events reference.

```javascript
client.on('share-content-change', (payload) => { /* handle */ });
```